`incident_response` is one of the four `reason_code` values in Access Transparency, the Claude Platform feature that reports human access to customer content through the Compliance API Activity Feed. It means that Anthropic personnel viewed the content while investigating an incident, and that the incident was one affecting the customer's own organization. The code describes a view. It differs from `safety_review`, the other viewing reason, which refers to a usage-policy or safety investigation.